Authentication is finished for a tram operator's service-alert rewriter. Its Anthropic Go SDK `client` was built with `option.WithFederationTokenProvider` and a function that fetches SPIFFE tokens. What remains is sending a first message to Claude and printing the answer.

The request goes through `client.Messages.New` with an `anthropic.MessageNewParams` value. This one selects `anthropic.ModelClaudeOpus5_6` (`claude-opus-5-6`), sets `MaxTokens` to 1024 and sends one user message:

```go
message, err := client.Messages.New(ctx, anthropic.MessageNewParams{
	Model:     anthropic.ModelClaudeOpus5_6,
	MaxTokens: 1024,
	Messages: []anthropic.MessageParam{
		anthropic.NewUserMessage(anthropic.NewTextBlock("Hello, Claude")),
	},
})
if err != nil {
	panic(err)
}
for _, block := range message.Content {
	if textBlock, ok := block.AsAny().(anthropic.TextBlock); ok {
		fmt.Println(textBlock.Text)
		break
	}
}
```

The reply arrives as a list of blocks in `message.Content`. The loop tests each with `block.AsAny().(anthropic.TextBlock)`, prints `textBlock.Text` for the first text block, and stops. The Workload Identity Federation settings stay on the client and don't appear in the request parameters.